A tech lead wants to know how much of a session's cache writing was repeated work, stored again after a request failed to reuse what the cache held. Three fields in Claude Code's status line JSON answer this, all in the `prompt_cache` object (v2.1.251 or later) that her script reads from stdin. `requests` is the number of API requests recorded for the main conversation this session; subagent requests aren't counted. `cache_write_tokens` is all tokens written to the cache this session. `miss_recache_tokens` is the tokens written by requests counted as misses, meaning requests that re-processed content the cache already held.

```bash
input=$(cat)
echo "$input" | jq -r '.prompt_cache // empty |
  "\(.requests) req, \(.miss_recache_tokens)/\(.cache_write_tokens) tokens from misses"'
```

A session might print `14 req, 310200/352000 tokens from misses`.